When automated safety monitoring, run by Anthropic, flags something for an organization on Enterprise Frontier Safeguards (EFS), people at that organization review it rather than reviewers at Anthropic. Anthropic sends the flagged item over, and the organization's job is to receive, investigate, and respond to it. These items are called Safety Cases. Reviewing them in-house is one of the two parts of EFS, which is in beta, alongside a customer-owned storage bucket.